**Proving ownership depends on how the server is packaged**

How an author proves ownership of a Model Context Protocol (MCP) server package depends on the ecosystem it ships in. An npm author adds a property to `package.json`, while a PyPI or NuGet author adds a token to the README. The steps differ because the MCP Registry defines a separate verification method per package type. The types it accepts include npm, PyPI, NuGet and Cargo (Rust). The registry is in preview, so breaking changes may happen before general availability.